**Cowork Memory plugin**

Cowork Memory is a plugin listed in the Claude marketplace. Its function is persistent memory across Cowork sessions, which means that context from one session remains available in later ones. According to its marketplace listing, the plugin automatically recalls four kinds of information from earlier work: past decisions, file changes, insights and errors. The listing gives the goal of this recall as making sure that users never lose context between sessions.